**Which user and mode a containerized MCP Inspector uses**

Uid `1000` is the identity that the MCP Inspector process has in Docker. It belongs to a non-root account named `node`, which cannot change the installed package. Unless told otherwise, the container serves the web interface on `0.0.0.0:6274` and does not try to open a browser automatically, because `--web` with auto-open off is the default. This behavior is built into `ghcr.io/modelcontextprotocol/inspector`, the image of the inspection tool for Model Context Protocol (MCP) servers.